A youth football coach's roster script produces a Word table with two equal columns, and this season it needs a third for jersey numbers. She would rather look up the sizes than work them out.

The `docx-js.md` tutorial in the resume-generator demo of the anthropics/claude-agent-sdk-demos repository lists precomputed equal column widths for the `docx` JavaScript library. They apply to a Letter-size page with 1-inch margins, where the total usable width is 9360 DXA (twentieths of a point, with 1440 to the inch):

```javascript
columnWidths: [4680, 4680]        // 2 columns
columnWidths: [3120, 3120, 3120]  // 3 columns
```

The coach switches the `Table` to the three-column array. Because the tutorial also says to set the width on each `TableCell`, she gives every cell `width: { size: 3120, type: WidthType.DXA }` to match.